Keeping a Claude API key out of Ruby code during local development needs no special configuration in the Anthropic Ruby SDK. Provide credentials through the `ANTHROPIC_API_KEY` variable, the `ANTHROPIC_AUTH_TOKEN` variable, or an `ant auth login` profile, then construct the client without arguments so that it finds them. Writing `Anthropic::Client.new(api_key: "your-api-key")` is the exception, meant for injecting a particular key. The recommended default is the bare constructor:

```ruby
require "anthropic"

client = Anthropic::Client.new
```